Retrieval Augmented Generation, or RAG, is the alternative to packing every piece of static and dynamic context into the prompt of a Claude support chatbot. With large amounts of context, the all-in-the-prompt design carries three risks: high costs, slower response times and reaching context window limits. RAG retrieves the relevant information for each query. In support systems that have extensive context requirements, it has been shown to increase accuracy, shorten response times and lower API costs.